Every new game mode makes a board-game companion app's data format bigger. Its server code assembles one JSON schema at runtime, covering cards, players, turns and expansions, and the developer wonders how far that schema can grow before Claude has trouble with it.

Structured outputs on the Claude API fit this design. The feature makes Claude's response follow a JSON schema, and a schema that code builds at runtime is sent as plain JSON in `output_config.format`, with `type` set to `json_schema` and the schema under `schema`. It is stable on supported models, including `claude-opus-5-6`.

Schema complexity is limited, though. The structured outputs schema rules set out the complexity limits and also cover schema compilation, so the developer should check the generator's largest output against them. The generator must also set `additionalProperties` to `false` on every object and leave out unsupported features, which return a 400 error.